Tomorrow Health builds what its Founder and CEO, Vijay Kedar, calls frontier AI, powered by Claude. In a testimonial on Anthropic's healthcare solutions page, Kedar says this AI reimagines how care is coordinated, governed and delivered outside the hospital, turning fragmented processes into intelligent systems that can scale with patients' needs. He frames the problem this way: "Home-based care is becoming the center of gravity in healthcare but the infrastructure was never built for it."